**When updating a Claude Code plugin won't install its packages**

Omar, a DevOps engineer, has run `claude plugin update` three times, and the plugin still carries a note saying its packages `were not installed, because ...`. More retries won't change the result.

This note in `/plugin` or `claude plugin list` means the dependency install can't run for the plugin at all, and it names the reason. Examples include a Yarn, pnpm, or `bun.lockb` lockfile, or a lockfile whose package manager isn't installed on this computer. Updating doesn't install the packages while that reason stands. The plugin loads, but parts that need the packages may not work.

The fix depends on the reason given:

- **The lockfile itself**: the plugin's author has to replace it, so Omar should contact them.
- **A missing package manager**: Omar installs it, then updates the plugin.